**Skills as the knowledge layer for MCP builders**

Anthropic's "Complete Guide to Building Skills for Claude" tells MCP builders that if they already have a working MCP server, "you've done the hard part." MCP is what connects Claude to a service and provides data access and tool invocation. The guide describes skills as the knowledge layer on top of that server: they capture the workflows and best practices the builder already knows, so that Claude can apply them consistently.